One Cloud Storage bucket cannot be shared between regions in a user profile's customer-owned storage control, so using both `us` and `eu` takes two buckets. Each is assigned by mapping the region code to an object containing `project_number` and `bucket_name`. Mapping a code to `null` drops its bucket, unmentioned regions are unchanged, and an enabled control needs a bucket in at least one region. The optional map is `buckets`, sent under `"storage": {"type": "enabled"}` to Update Google-Managed Data Controls, the beta Claude API endpoint for Claude on Google Cloud's Agent Platform.